Hana's alerting script at a publishing company pings the team whenever someone edits the contents of a Claude Code configuration profile. Yesterday it fired, yet the administrator insists that he only changed the profile's title and saved the same settings back.

Both can be right. The script reads `org_claude_code_managed_settings_profile_updated` activities from the Claude API's compliance activities feed (`GET /v1/compliance/activities`), which log updates to Claude Code managed-settings profiles. The optional `updated_fields` array on that activity lists which fields the update carried: `"name"`, `"settings"`, or both. It records what the request wrote and is not a value diff, so a field sent with its existing value still appears. Hana should word her alert as "settings were written" whenever `"settings"` is listed, since its presence does not prove that the contents differ, and she should handle the array being absent.